The cost calculator for a sailing-forecast service reads a version number out of each model ID to decide how many extra tokens file editing adds. It breaks on `claude-mythos-preview`, which has no number to parse, and the developer is tempted to default to the lower figure.

The higher figure is correct. The service uses Claude Platform's text editor tool, which lets Claude view and modify text files and requires additional input tokens beyond the base tokens. For `text_editor_20250728`, Claude Mythos Preview is grouped with Claude 4.7 and later models at 974 additional input tokens. The 745-token figure applies to Claude 4.6 and earlier models. Defaulting low would undercount by 229 input tokens, so the calculator needs an explicit case for `claude-mythos-preview` that returns 974. Those tokens are billed under the model's standard input token pricing.